The `max_tokens` limit needs room for two things on Claude Sonnet 5.5: the model's thinking and the reply you expect. Thinking counts against the limit even when its content isn't returned to you, so a value chosen for a request without thinking can cut the reply off. For agentic coding, set the parameter to 128,000, which is the model's maximum, and stream the response.

```json
"max_tokens": 128000
```